# Decision Guide: Four Ways to Shape Claude's Response

The techniques below come from reference answers in the evaluation set of the Claude Cookbook guide "Retrieval augmented generation", published July 2, 2024, in the era of Claude 3 models. Each addresses a different need.

**You want deeper, more usable analysis.** Assign Claude a role in the system prompt. According to the reference answer on this topic, a role-based system prompt produces a financial analysis that is more detailed, more structured and more actionable than one requested with no specific role.

**You want a well-organized prompt that includes examples or reasoning.** Combine XML tags with other prompt engineering techniques. Multishot prompting, which means showing Claude examples, goes in `<examples>` tags. Chain of thought, which means having Claude reason step by step, uses `<thinking>` and `<answer>` tags. The reference answer calls the result "super-structured, high-performance prompts".

**You want JSON.** Tool use can produce it, and the reference answer rests on three points:
- Provide one tool only.
- Set `tool_choice` explicitly.
- Write the tool's name and description from the model's perspective.

**You want Claude to pick up from text you have already started.** The mechanism depended on the API. With the Messages API, a partial response was continued when the last message carried the assistant role. With the Text Completions API, the beginning of the response could be pre-filled directly in the prompt string. This answer was written for older Claude 3-era models, so it describes how those APIs behaved in that period.